**Which method starts SDK-managed tool calling in my language?**

To have a Claude SDK execute tools and feed results back automatically, begin at the client, go to its beta area, then to messages. A TypeScript developer ends at `client.beta.messages.toolRunner()`, and a Python developer at `client.beta.messages.tool_runner()`. Java reaches it through method calls, `client.beta().messages().toolRunner()`, while PHP uses arrows, `$client->beta->messages->toolRunner()`. In C# the path is `client.Beta.Messages.ToolRunner()`, and in Go it is `client.Beta.Messages.NewToolRunner()`. Each of these six calls leads to the same feature, the tool runner.